A contract saved as a PDF, one kept as a DOCX file, and one copied in as pasted text can all be analyzed by the same command. Those are the three input formats named in the Claude plugin marketplace listing for LegalZoom's plugin. The command that accepts them and runs the analysis is `/review-contract`, part of the LegalZoom plugin.